`evaluated_permission` is a field on two tool call events in Claude Managed Agents (beta), and together with the usually present `evaluation` field it shows how the call was evaluated. `agent.tool_use` carries it for prebuilt agent tools such as bash and file operations, and `agent.mcp_tool_use` carries it for MCP server tools. Java and PHP spell it `evaluatedPermission`, while C# and Go use `EvaluatedPermission` and `Evaluation`. Results follow in `agent.tool_result` and `agent.mcp_tool_result`.